Adaeze is writing an export of staff spending caps for a university on Claude Enterprise. Her first attempt loops over the response as if it were a plain list and crashes. After a quick patch, the export stops short of the full staff.

Both symptoms come from the response shape of List Effective Spend Limits (`GET /v1/organizations/spend_limits/effective`), a beta Claude API endpoint supported for Claude Enterprise organizations only. A successful HTTP 200 response is a JSON object with two top-level fields. `data` is the array of spend summary rows, and `next_page` is a string or `null`:

```json
{
  "data": [],
  "next_page": "next_page"
}
```

Adaeze should iterate over `data`. When `next_page` holds a string, she sends that opaque cursor as the `page` query parameter of the next request. Pagination goes by member, so one member's period rows never split across pages.